# Choosing a Content Flag for Claude Code's OpenTelemetry Export

Exporting Claude Code telemetry to your own backend through OpenTelemetry (OTel) is opt-in and needs explicit configuration. It is separate from Anthropic's own operational telemetry. With no content flag set, metrics and events hold no raw file contents or code snippets. Events can include them once a variable such as `OTEL_LOG_TOOL_DETAILS` or `OTEL_LOG_RAW_API_BODIES` is set, and trace spans are a separate data path.

**To read what people asked**, set `OTEL_LOG_USER_PROMPTS=1`. Otherwise only prompt length is recorded. The text lands in both `prompt` and `prompt_text` on `user_prompt` events.

**To read what Claude answered**, set `OTEL_LOG_ASSISTANT_RESPONSES=1`. Otherwise only response length is recorded, with one exception: an unset variable falls back to `OTEL_LOG_USER_PROMPTS`. A value of `0` keeps responses out of events while prompts are logged.

**To see tool arguments and parameters**, set `OTEL_LOG_TOOL_DETAILS=1`. They go only to your OTel endpoint and never to Anthropic, but they may contain sensitive values for your backend to filter or redact. Sessions that Claude Desktop owns name its in-process servers and their tools in tool events even with the flag off.

**To see what tools returned, in traces**, set `OTEL_LOG_TOOL_CONTENT=1`. The `claude_code.tool` span gains a `tool.output` span event with raw file contents, Bash output, or MCP tool, WebFetch and WebSearch results, each attribute truncated at the content limit (60 KB by default).

**To capture whole Messages API requests and responses**, set `OTEL_LOG_RAW_API_BODIES` in your shell, user settings or managed settings, since project and local settings ignore it. The bodies can contain the system prompt, every prior turn and tool results, so enabling it implies consent to everything the other `OTEL_LOG_*` content flags would reveal. Claude's extended-thinking content is always redacted from them.